**Worked Example: A Week of Contributing to MCP**

Priya builds servers with the Model Context Protocol (MCP) and wants to give something back, though she has no protocol change to propose.

On Monday she browses the open issues of an MCP SDK that she uses and finds a bug report. She follows the reported steps, sees the same failure and adds a comment saying so. Reproducing reported bugs is an established way to help the project, and it asks for no patch from her.

On Wednesday she notices that the SDK has a release candidate. She tests it against the draft specification, which is the target that the project asks contributors to use for release candidate testing, and finds a mismatch. Because the problem concerns an SDK, she opens the issue in that SDK's own repository.

An AI assistant helped her write up the finding, so she states that in her report. MCP contributors must disclose AI assistance of any kind.

On Friday, having read the SDK repository's contributing guide, she prepares a small code fix. She also thinks about improving a piece of documentation that is not part of the specification, and she checks how each would be licensed:

| Contribution | License |
|---|---|
| Her code fix | Apache-2.0 |
| A change to a specification | Apache-2.0 |
| Other documentation | CC-BY-4.0 |

Her fix would be licensed under Apache-2.0, the license shared by code and specifications, while the documentation improvement would fall under CC-BY-4.0.